**Q: I'm building a small Rust dashboard for the self-hosted work in one of our environments. How can I list the items, inspect or update one, and get numbers on the queue?**

Four beta methods on `client.beta().environments().work()` in the Anthropic Rust SDK cover this.

For a single item, `retrieve(WorkRetrieveParams)` sends `GET` and `update(WorkUpdateParams)` sends `POST` to `/v1/environments/{environment_id}/work/{work_id}`. Both return a `BetaSelfHostedWork` when awaited.

For the items in an environment, `list(WorkListParams)` sends `GET /v1/environments/{environment_id}/work` and returns a `Page<BetaSelfHostedWork>`.

For the queue, `stats(WorkStatsParams)` sends `GET /v1/environments/{environment_id}/work/stats` and returns `BetaSelfHostedWorkQueueStats`. Each of these paths includes an environment ID, and only `retrieve` and `update` also include a work ID.